A developer at a small consultancy wants software that listens to the team's video calls and produces live text, a read on the mood and a recap. She uses Claude and wonders whether any ready-made guidance exists for this kind of build.

The Zoom plugin, kept in the `partner-built` folder of Anthropic's knowledge-work-plugins GitHub repository, includes it. The plugin is a Claude plugin for planning, building and debugging Zoom integrations. Under its general skill sits a use-case guide titled "AI Integration", at `partner-built/zoom-plugin/skills/general/use-cases/ai-integration.md`.

The guide covers building real-time AI features for Zoom meetings with real-time media streams. It names four purposes: live transcription, sentiment analysis, meeting summarization and intelligent automation. The first three match what she asked for, and the guide carries JavaScript examples for each of them.